**Q: How does a Managed Agents session get hold of a document that's already sitting in the Files API?**

There are two routes. One is to mount the file in the session's sandbox. The other is to refer to the file's `file_id`, the unique ID that the Files API returned at upload, in a `user.message` event.

Files API usage differs by product, so this isn't identical to the Messages API, where the `file_id` goes in a `document`, `image` or `container_upload` block of the request. Note also that using a file in one Managed Agents session doesn't tie it to that session. Files are scoped to the workspace, and any API key with access to that workspace can reach them.